The **Remember password for `<host>`** checkbox appears in Claude Desktop's sign-in dialog on Windows when an SSH remote session's host asks for the account password. Administrators who want saved passwords off should act before devices begin using the OpenSSH client. Neither a bootstrap server nor the Enterprise Admin Console can carry this setting, so it goes into Claude Code managed settings on the device. The key is `disableSshSavedPasswords`, with the value `true`.